Nothing in an aquarium-care chatbot records what it sends to the Claude API. Its developer suspects the timestamp in the system prompt is costing Claude Sonnet 5.5 its earlier reasoning, and wants to delete it and call the job done.

Without recordings, that fix can't be proven. A preserved-thinking migration finds the edits to the `system` prompt, `tools` or earlier messages that invalidate `thinking` blocks, confirms them with the API's response, fixes them one at a time and verifies each fix the same way. Captured request bodies are the measurement channel for all of it.

For an application that can't capture bodies yet, adding the capture is the first diff of the workflow. It records at the HTTP layer where possible, keeps only the body and the `anthropic-beta` header, and writes one conversation per `.jsonl` file. The timestamp change follows.